**Q: Our marketplace is already in Claude Desktop's `allowedPluginMarketplaces`. Listing it again under `extraKnownMarketplaces` in managed settings looks redundant. Can I delete it?**

Keep it. In Claude Desktop on 3P, when the Claude Code managed settings name a plugin in `enabledPlugins`, Claude Code ignores the copy of that plugin that Claude Desktop delivers. Without the `extraKnownMarketplaces` entry, the plugin doesn't load, so its hooks don't run. The two keys belong together:

```json
"extraKnownMarketplaces": {
  "acme-internal": {
    "source": { "source": "git", "url": "https://git.acme.example.com/claude-plugins.git" }
  }
},
"enabledPlugins": {
  "prompt-guard@acme-internal": true
}
```

One consequence affects version control. Claude Code makes its own clone of the marketplace, and that clone follows a branch or tag, not the commit that you pinned for Claude Desktop.